Rosa handles marketing for a regional furniture retailer, and her manager has asked why the shop's buying guides rarely show up in Google's AI-generated search answers. She would like one toolkit for Claude that treats the question from several sides, not a single prompt copied from a forum.

The AEO & AI Overview Optimizer plugin by Automations.app is built for that subject. It is listed in the Claude plugin marketplace and bundles 16 Agent Skills for AEO and Google AI Overviews. The listing describes these skills as "evidence-based"; that wording is the listing's own claim. Each skill has its own name and job, such as `aio-diagnosis-triage` or `aio-answer-first-rewrite`. To get the bundle, Rosa opens its page at claude.com/marketplace/plugins/aeo-ai-overview-optimizer-automations-app and chooses "Add to Claude".